**Q: A colleague told me Aura Intelligence got 100% accuracy across the board when it used Claude to classify workforce data. Is that right?**

No, the 100% figure covers only three sectors. Anthropic's case study on Aura Intelligence, a workforce analytics company, reports that Aura achieved 94% overall classification accuracy with Claude in Amazon Bedrock. Accuracy reached 100% in the tech, finance and medical sectors, which the case study describes as key industries. So 94% is the number to quote for Aura's classification tasks as a whole, and 100% should be quoted only together with those three sectors. Both figures are the results reported for Aura's own data and tasks.